An onboarding note for a dog-walking marketplace needs a paragraph on calling the Claude API by hand, and the engineer drafting it has a complication. Some colleagues hold an API key, while newer hires have only signed in through the `ant` command-line tool with `ant auth login`. A single copy-paste header line would be wrong for one of the two groups.

The rule to write down is that the kind of credential decides the header. An API key goes in `x-api-key`, a header that is only for API keys. An access token from `ant auth login` goes in `Authorization` as a bearer token.

```bash
# Colleagues with an API key (stored here in a variable of their own)
-H "x-api-key: $MY_KEY"

# Colleagues signed in with ant auth login
-H "Authorization: Bearer $(ant auth print-credentials --access-token)"
```

The note can add that CI uses Workload Identity Federation.